**`document_ids` compared with `paths`**

`document_ids` are identifiers for files that your application has staged for the browser. They serve deployments where the executor, the code running Claude's browser calls, cannot read the application's files directly. `paths` serve the opposite case: they are locations on the executor's filesystem, used when direct reading is possible, which is also the condition for populating a download's `path`. Both are inputs to `file_upload`, an optional member of the Claude API's browser use tool. Your application decides what each identifier means and should resolve identifiers only to files staged for the task, mirroring how `paths` are scoped.